# Code review: a Linked billing button copied from the sign-in button

A developer working with Claude Platform OAuth (beta) wanted a button for Linked billing and started from the app's existing Claude sign-in button. The app's back end uses the same route names as Anthropic's samples. The submitted markup, with the logo's path data shortened, was:

```html
<a class="claude-button" href="/auth/claude">
  <svg xmlns="http://www.w3.org/2000/svg" viewBox="0 0 24 24" width="20" height="20" aria-hidden="true">
    <path fill="#D97757" d="..."/>
  </svg>
  Link your Claude account
</a>
```

**Keep the structure.** Copying was a sound start, because the two samples match in element, class and logo. The SVG is right as written: it precedes the text, has a `viewBox` of `0 0 24 24`, measures 20 by 20, sets `aria-hidden="true"`, and fills its path with `#D97757`.

**Fix the link.** `/auth/claude` is the route that begins a sign-in. A Linked billing button must lead to the back-end route that starts the approval, which is `/claude/billing/link` in the sample.

**Fix the words.** "Link your Claude account" is one of the six sign-in labels. Linked billing has just one phrase, "Link your Claude organization".

The corrected button changes those two things and nothing else:

```html
<a class="claude-button" href="/claude/billing/link">
  <svg xmlns="http://www.w3.org/2000/svg" viewBox="0 0 24 24" width="20" height="20" aria-hidden="true">
    <path fill="#D97757" d="..."/>
  </svg>
  Link your Claude organization
</a>
```